A hydrologist named Rafael is moving a river-flow simulation to new code. The old and new programs print decimal results that disagree only in the last few digits, and an exact match would mark them as different.

The code-modernization plugin for Claude Code allows for this. Its version 1.0.0 changelog, under "Comparison that fits real output," says floating-point output can be compared within a tolerance, which is an allowed margin of difference. The tolerance has two conditions: it must be declared, and it must be justified. Rafael therefore states the margin and gives the reason for it. The comparison result also lists masks and approvals, so a colleague reading it later can see what was masked and what was approved.